# Choosing how to pick up an earlier conversation with `claude -p`

Claude Code's non-interactive mode, started with `claude -p`, offers three ways to point a new prompt at an existing conversation. The right one depends on what you know about that conversation.

| What you have | What to pass |
|---|---|
| It was the last conversation | `--continue` |
| Its session ID | `--resume` followed by the ID |
| Its `.jsonl` transcript file | `--resume` followed by the file's absolute path |

**Pick `--continue` for a single thread of work.** It needs no argument and goes to the most recent conversation. If the work happened in a background session, the session's state matters: from Claude Code v2.1.257 on, `--continue` will open a finished background session but will not open one that is still running.

**Pick `--resume` with a session ID when conversations overlap.** "Most recent" stops being a useful selector once you run more than one conversation, so record each session ID and resume by name. This choice also frees you from the starting directory. Claude Code searches for the ID in any project on the same machine, which means the resuming command can run somewhere other than where the session began.

**Pick `--resume` with a path when you hold the transcript.** A session's conversation is stored in a `.jsonl` transcript file. Hand `--resume` the absolute path to that file where the session ID would otherwise go, and Claude Code carries on with the conversation the file contains:

```bash
claude -p "Continue that review" --resume /absolute/path/to/session.jsonl
```